# Decision Guide: Does the Claude Cowork Campaign Example Match Your Nonprofit?

Claude Academy's nonprofit marketing tutorial shows Claude Cowork, an Anthropic product, applied to a year-end campaign. The questions below help a nonprofit compare its own situation with the one in the example.

**Is the campaign landing on someone outside marketing?** That is the case the tutorial shows. Its user is an operations lead at an organization without any marketing staff, and she has five hours a week in which to plan a year-end campaign.

**Do you need help with one task or with the whole campaign?** The example covers the full arc. Claude Cowork is used to plan the campaign, to draft the appeal (the message asking supporters to donate), to raise issues before that appeal is sent, and to turn the results into a board deck.

**Does your appeal include tax language?** Expect to involve an accountant if you follow the example. Before the appeal is sent, Claude flags its tax wording so that an accountant can confirm it. The confirmation is the accountant's job in the example, and Claude's part is to point out the wording.

**Will your board want to see how the campaign went?** The example ends with that need. Once the campaign is over, the operations lead receives a board deck, meaning a presentation for the organization's board. The deck is short, and Claude Cowork builds it from the campaign's results.